Pressmaster, a platform that uses Claude to produce thought leadership content for founders and executives, keeps its user workflow deliberately simple, according to Anthropic's case study. There are four steps, taken in order. The user completes a short interview, reviews the resulting drafts, approves them, and then schedules the content. Approval comes after review and before scheduling.